**`read_page`, `find` and `get_page_text` side by side**

`read_page`, `find` and `get_page_text` are the three members of the browser use tool (`browser_toolset_20260801` on the Claude API) that return a page as text.

- `read_page` gives the accessibility tree, with a reference tag on each element.
- `find` gives the elements that match a description written in natural language.
- `get_page_text` gives the visible text as plain text and puts the main article content first in priority.

That priority makes `get_page_text` the choice for articles, documentation and other pages heavy with text. Your application executes all three, and whatever a page supplies should be treated as untrusted input.